**I pass `scope=billing:attribution` on refresh to be explicit, like my OAuth library suggests. Why is it rejected?**

Drop the parameter. A Linked billing refresh (Claude Platform OAuth, in beta) gets `invalid_scope` when the request sends a `scope` parameter, and also when `billing:attribution` is no longer on your app. Nothing was revoked, so resend the same refresh token once that's corrected.

Two neighboring errors are just as recoverable. `invalid_client` means that your client assertion failed; that is the JWT from your identity provider that authenticates your app to `auth.claude.com`, so check its claims. Another `4xx` such as `invalid_request` calls for correcting the request itself. `invalid_grant` is different: stop sending the token when you see it.